**Passing one or two arguments to a user-invoked skill**

To run a user-invoked skill in Claude Code, a user types a slash and the skill's name, then any arguments after it. Anthropic's example-plugin documents two sample calls, the first passing `my-argument` alone and the second passing `arg1` and `arg2`:

```
/example-command my-argument
/example-command arg1 arg2
```

Both lines invoke the skill named example-command, which is defined in the plugin's `skills/example-command/SKILL.md` file.